**Sharing a Claude Tag Bundle between people and automation**

If colleagues have already added 120 allow and block entries to a Claude Tag Bundle, a script has room for 380 more. Entries added by people and entries added by code draw on one total of 500 per Bundle. The request that would create entry number 501 doesn't succeed, and the Claude Tag API (beta, Claude Enterprise organizations only) answers it with `400`. The error code that identifies a full Bundle is `domain_limit_exceeded`.